Instructions for Claude, the account-wide setting that applies to all of a user's conversations with Claude, can describe several kinds of things. Examples include the approaches or methods the user prefers, the terms or concepts the user commonly uses, the scenarios the user typically encounters, and general instructions about communication. Claude considers these general instructions in its responses.